# How to register an OpenTelemetry destination with the Claude API

A telemetry destination tells the Claude API where to deliver an organization's OpenTelemetry spans: an OTLP/HTTP endpoint on a collector that you run. You create one with a POST request and a JSON body.

**Step 1: choose the collector's base URL.** It must use `https` and a hostname rather than an IP address, and any port you give must be 443. Leave off `/v1/traces`, because the API appends that path on delivery.

**Step 2: write the body.** Two fields are enough. `endpoint_url` holds the base URL, and `workspaces` says which workspaces the destination covers. The value `{"type": "all"}` covers every workspace of the organization.

**Step 3: set the headers.** Send `Content-Type: application/json`, `anthropic-version: 2026-10-21`, and your API key as a Bearer token in the `Authorization` header.

**Step 4: send the request** to `https://api.anthropic.com/v1/organizations/telemetry_destinations`:

```bash
curl https://api.anthropic.com/v1/organizations/telemetry_destinations \
    -H 'Content-Type: application/json' \
    -H 'anthropic-version: 2026-10-21' \
    -H "Authorization: Bearer $ANTHROPIC_API_KEY" \
    -d '{
          "endpoint_url": "https://gateway.example.com",
          "workspaces": {
            "type": "all"
          }
        }'
```

The `Authorization` line uses double quotes so that the shell expands `$ANTHROPIC_API_KEY`. Replace `https://gateway.example.com` with your own collector's address.

An organization can have at most 10 destinations, and disabled ones count toward that limit. This host and this API-key authentication apply to the Claude API at `api.anthropic.com`. Claude Platform on AWS and Google Cloud (Anthropic managed) use other URLs and other credentials.